To capture attestation changes that become queryable late, a pipeline that already ingests all of `GET /v1/compliance/activities` has to revisit time it has covered. Anthropic's Compliance API Activity Feed can surface an `org_security_control_attestation_updated` activity with a past `created_at`, which a read of only newer activities skips. The fix has two parts, both skipping any `id` already stored. Every run goes back over the last 4 hours, and one run a day goes back over 15 days, which also recovers activities missed when runs fail or stop for longer than 4 hours. These are the 4-hour re-read and the daily 15-day re-read.